Manhattan food trucks get their next-day parking suggestions from an agent at 8:00 PM, and the app's developer has written a helper that shifts a UTC hour whenever the clocks change.

That helper is unnecessary with a scheduled deployment in Claude Managed Agents (beta). Its `timezone` takes an IANA identifier such as `"America/Los_Angeles"`, and the cron schedule matches literal wall-clock time in that zone. The expression `"0 20 * * *"` in `America/New_York` fires at 8:00 PM local time whether EST or EDT is in effect.

Literal matching has two side effects on clock-change days. A wall-clock time that does not exist on a spring-forward day, such as 2 AM, is not triggered. A time that occurs twice on a fall-back day fires twice. The 8:00 PM slot lies outside the affected 1–3 AM local window.